Budget season has arrived at a nonprofit, and Samuel, the finance director, has to decide whether staff handing work to Claude is worth the cost. Login counts look healthy, but they say nothing about results.

Four metrics show whether a Claude Cowork rollout is paying off:

- hours re-allocated per week, self-reported by users
- named wins per cohort
- workflows now running on Claude
- a cost-to-value comparison

These measures look beyond "time saved," which misses the biggest source of impact: work that wasn't happening before. Samuel surveys staff about specific workflows to collect re-allocated hours, asks the grants and programs cohorts to name their wins, lists the workflows that now run on Claude, and sets the cost against that value. If the results are weak, he checks adoption and depth of use first, since low value almost always traces back to an engagement or adoption problem upstream.